**Two signatures ahead of one tool call**

A response from Claude Fable 5.1 in the Claude API can show two signed `thinking` blocks before a single tool call:

```json
[
  {"type": "thinking", "thinking": "", "signature": "EqMBCkYICxIM..."},
  {"type": "thinking", "thinking": "Tokens in auth.py last an hour. Checking whether session.py refreshes them.", "signature": "Es8CCkYICxIM..."},
  {"type": "tool_use", "id": "toolu_01A09q90qw90lq917835lq9", "name": "read_file", "input": {"path": "session.py"}}
]
```

The second is a standalone block describing the upcoming call, which explains its separate signature. Blocks of this kind show up whether or not interleaved thinking is in use and can coexist with it. They are progress updates, a beta feature.